**Q: A colleague set up our Anthropic OpenTelemetry destination months ago and I've lost track of a header value. I can read it back through the Terraform data source, can't I?**

You can't. Header values on an Anthropic telemetry destination are write-only and are never returned. The `anthropic_beta_telemetry_destination` data source in the Anthropic Terraform provider exposes `header_names`, a list of strings that contains only the names of the registered request headers, meaning the headers sent with every delivery to the destination's OTLP/HTTP endpoint.

```hcl
output "header_names" {
  value = data.anthropic_beta_telemetry_destination.example.header_names
}
```

This output confirms which headers are registered, given a data block labelled `example`, but it reveals nothing about what they hold.